One import line keeps a ski resort's snow-report writer from compiling. The Rust developer enabled the client for the Anthropic-run offering on Google's cloud, then pasted the same name from her terminal into the `use` statement.

The two names differ by one character. In the Anthropic Rust SDK (beta), the Cargo feature for Claude Models on Google Cloud (Anthropic managed) is `google-cloud`, with a hyphen. A Cargo feature is an optional build switch, and its name goes on the command line:

```bash
cargo add anthropic --features google-cloud
```

The module that the code imports from `anthropic::platforms` is `google_cloud`, with an underscore:

```rust
use anthropic::platforms::google_cloud;
```

She also confirms that she picked the right offering. Claude Models on Google Cloud (Google managed) is a separate platform, and both its feature and its module are named `vertex`.